The `customer-inquiry-intake` skill in the Claude for Manufacturing plugin checks manufacturability first, and a hard disqualifier stops the intake of an RFQ (request for quote) before the customer is asked anything. The skill limits what counts as one. A hard disqualifier that is only arguable from a missing field is not a disqualifier; it is a scoring input. The skill therefore tells Claude: "Never stop the sequence on a blank."